The Inference hooks flow for a Claude Enterprise organization begins when a user submits a prompt on a governed surface. Anthropic then makes an HTTPS `POST` to the endpoint configured for the organization's AI security server, placing the conversation transcript in the request body. The server evaluates that content and replies with a verdict that allows or denies the request. Its reply has to arrive within the verdict timeout, which the organization configures and which is 5 seconds by default.